One headers helper script can be shared by several MCP servers in Claude Desktop on 3P, because the script is normally told which server it is running for. The app passes the `name` of the `managedMcpServers` entry whose `headersHelper` it is executing. A script should double-quote that value, check it against the known server names, and never hand it on to another command. The value arrives in `CLAUDE_CODE_MCP_SERVER_NAME`:

```sh
#!/bin/sh
if [ "$CLAUDE_CODE_MCP_SERVER_NAME" = "tickets" ]; then
  echo '{"X-Tenant": "a"}'
else
  exit 1
fi
```